**Q: How has T. Rowe Price organized leadership for its AI work? Was that structure in place before the Claude expansion was announced?**

It was announced earlier. T. Rowe Price's use of Claude runs under the AI leadership model that the firm announced in August, ahead of the September 10, 2026 announcement with Anthropic on expanding Claude across its investment organization. The model does two things. It places AI leaders inside Investments and Global Distribution. It also charges T. Rowe Price Labs, the firm's enterprise AI and data innovation hub, with evaluating and scaling AI across the firm. All three areas of Claude use (research, multi-step processes, and tool building) run under this model.